**Q: I've run plenty of `/steward` watches in Claude Code, but today one printed "In this session there's a way around the watch's limits". What is it warning me about?**

Something configured in your session lets certain commands get past the limits that apply to a watch, which is Claude's ongoing work on your pull request under `/ship` or `/steward`. The setting could be a rule, a hook, a plugin, or the sandbox, and the text that follows the message names it. The phrase `In this session there's a way around` can end with `the watch's limits`, `these limits`, or `my limits`. To review your rules, type `/permissions` in a terminal session or open your settings files. If you want the watch ended while you decide what to do, type `/steward stop`.